**Answering a host who asks the app to unmute**

When a meeting host requests an unmute, an app built on the Zoom Windows Meeting SDK can go along with it or disregard it. The two responses are `Accept()` and `Ignore()` on an `IRequestStartAudioHandler`, and which one fits depends on the app's logic. The Zoom plugin's architecture guide auto-accepts, but only once it has verified the pointer is not null. The handler arrives as the argument to the listener callback `onHostRequestStartAudio`.

```cpp
if (handler) {
    handler->Accept();  // or handler->Ignore()
}
```